A published reason code stands behind every instance of human access under Access Transparency, the Claude Platform feature that reports Anthropic staff views of an organization's covered content through the Compliance API. The permitted purposes number two: safety review and incident response. For an organization with the feature enabled, Anthropic personnel do not view its content for any other purpose, and they do not view it without a code.